**An altered signature in a resent thinking block**

When the `signature` on a `thinking` block has been modified before the block goes back to the Claude API, the request is always refused with a 400. The value of `thinking.block_binding.prefix_mismatch_behavior` (beta `thinking-binding-controls-2026-08-01`) has no effect on this outcome. The message shares its leading clause, ``Invalid `signature` in `thinking` block``, with the history-editing error but lacks the words "bound to a different conversation". That absence identifies it as the tampered signature error.